**What can I filter on when listing spend limit increase requests for Claude Enterprise, and what order do they arrive in? Also, my count is lower than last month's export.**

The Spend Limits API's `GET /v1/organizations/spend_limit_increase_requests` returns the newest requests first. It filters by `actor_ids[]` and by `status[]`, whose values are `pending`, `approved` and `denied`. To pass several values, repeat the bracketed parameter:

```text
GET /v1/organizations/spend_limit_increase_requests?status[]=approved&status[]=denied
```

Departures are one possible cause of the smaller count: once a requester is no longer a member of the organization, their requests drop out of the list. Also confirm that you followed `next_page` until it was `null`, and keep your filters unchanged while paging, since an old cursor with new filters returns a 400. The key needs `read:spend_limits`.